**Summaries arrive in one piece now. Is streaming broken?**

*With `display: "summarized"`, Claude Opus 5.6 gives me the thinking summary late, then text flows normally. Bug in my client?*

That is the expected behavior. Claude Opus 5.5 streams each thinking summary while the reasoning is under way. Claude Opus 5.6 holds each summary until the reasoning has ended and returns it then. Only the summary's timing changed, and the remainder of the response still streams.

A client built around Claude Opus 5.5 may have relied on summary text as a sign of activity. For Claude Opus 5.6, update it to show progress on its own during the wait, and make sure its timeouts don't end the request before the summary arrives.